Specialists first, lead last: that is the creation order for a multiagent team in Claude Managed Agents (beta). The lead refers to each specialist by ID, and an ID comes back from `client.beta.agents.create`. Once a Python script holds the specialist objects, it lists their IDs, along with `{"type": "self"}` for copies of the lead, in `predefined_agents`. The calls below are abbreviated.

```python
reviewer = client.beta.agents.create(name="Concurrency reviewer", ...)
test_writer = client.beta.agents.create(name="Test writer", ...)
lead = client.beta.agents.create(
    name="Engineering lead",
    multiagent={"type": "multiagent_20261001",
                "subagents": {"type": "enabled",
                              "predefined_agents": [reviewer.id, test_writer.id, {"type": "self"}], ...},
                ...},
    ...
)
```